**Toggled a plugin on claude.ai and Cowork looks the same?**

Suppose you enable or disable a plugin for your claude.ai account partway through your work, and the open session shows no change yet. When that session is a Cowork session running in the cloud, there is no need to leave it right away. Carry on for a few messages first. Opening a new session is the step to take only when those messages pass and the plugin change hasn't shown up.